**Sort order when listing service accounts on the Claude API?**

Newest first, by creation time. `GET /v1/organizations/service_accounts`, the List Service Accounts endpoint, puts the most recently created service account at the start of the `data` array, and older ones follow. As you move through pages with the `next_page` cursor, you go further back in time.

The ordering key is creation time, not the name or the time of the last update. If you want the list alphabetically, fetch the pages and sort them in your own code. The call needs an OAuth access token with the `org:admin` scope; Admin API keys are not accepted.